# The life of a library marketplace, told in feed events

A marketplace holds plugins and carries a default installation setting, which governs who can use the plugins that inherit it. This timeline shows what a Claude Enterprise organization sees on its Compliance API Activity Feed while it uses the Plugins API and claude.ai.

1. **The first upload.** It creates the library marketplace, and `marketplace_created` is emitted. The marketplace ID in the event is the one that `GET /v1/organizations/plugin_marketplaces` returns. Plugin and version IDs match in the same way. The feed can also name a marketplace that the API does not list, for instance one of Anthropic-published plugins.

2. **One plugin gets its own setting.** Setting or removing an installation setting emits `plugin_installation_preference_updated`. The event identifies the plugin by `name` and `marketplace_id`, not by `id`, so a lookup needs that pair.

3. **The default changes.** Suppose twelve plugins inherit it. All twelve organization-wide values change, yet the feed gains a single `marketplace_updated` event and no per-plugin events. The same event name is also used when an administrator or owner starts a synchronization in claude.ai.

4. **A marketplace is deleted.** When a marketplace is deleted in claude.ai, its plugins go with it. One `marketplace_deleted` event covers them all.

The last step belongs to a family of silent removals. Git synchronization, deletion of a member's account, and deletion of the organization also remove plugins without per-plugin events. The Plugins API reports no deletions and leaves a deleted plugin out of the next list, so a periodic full re-list is the way to catch them.